**Q: Which sandbox network or isolation keys trigger Claude Code's approval prompt in server-managed settings?**

Where Claude Code asks for approval (interactive sessions on an API key, `CLAUDE_CODE_OAUTH_TOKEN`, or a Claude apps gateway sign-in, for instance), the user must approve settings that weaken the sandbox's isolation or let its proxy read, reroute, or authenticate traffic:

- `sandbox.network.tlsTerminate`
- `sandbox.network.httpProxyPort`
- `sandbox.network.socksProxyPort`
- `sandbox.credentials`
- `sandbox.allowAppleEvents`
- `sandbox.allowNestedUserNamespaces`
- `sandbox.allowNewRepositories`
- `sandbox.enableWeakerNestedSandbox`
- `sandbox.enableWeakerNetworkIsolation`
- `sandbox.filesystem.disabled`
- `sandbox.network.allowAllUnixSockets`
- `sandbox.network.allowUnixSockets`
- `sandbox.network.allowMachLookup`

One exception applies: a `sandbox.credentials` block holding only `deny` rules or `"preset": "standard"` needs no approval, because it restricts the sandbox and hands the proxy no credential. Rejecting settings that do need approval makes Claude Code exit.